**Prompt caching in the Claude API**

Prompt caching is a Claude API feature that lets an application reuse long text it sends with every request. Consider a support app that attaches a returns policy of about 3,000 tokens to each customer question, while the question itself is only about a dozen tokens. With prompt caching, later requests read the policy from the cache instead of having it processed as new input each time. Those requests are quicker to process, and the tokens read from the cache cost a fraction of the normal price.